The curated dataset used to fine-tune Claude for legal summarization is built in two moves. First, gather the instances in which Claude produced an inadequate summary. Second, compile those problem cases so that each original legal document sits alongside a summary you have corrected. The corrected versions are what teach Claude the behavior you want during fine-tuning, the retraining of the model on custom data, which is currently available only through Amazon Bedrock.